**Surely a coordinator can only call agents I've registered for it? I haven't touched any `subagents` settings on my `multiagent_20261001` agent in Claude Managed Agents (beta).**

With untouched settings it can do more than that. On this type `subagents` is enabled by default, and so is `inline_agents` inside it. Inline agents are agents the coordinator defines itself, so out of the box it may delegate to workers that you never configured.

To stop that while keeping your roster (the agents you listed), set `subagents.inline_agents` to `{"type": "disabled"}`. When dynamic workflows are on, which is also the default for `multiagent_20261001`, disable `inline_agents` under `workflows` too and list your workers in `workflows.predefined_agents`.